`anthropic` releases below 1.1.0 (Python) and `@anthropic-ai/sdk` releases below 0.121.0 (TypeScript) ship a tool runner (beta) that ends when the Claude API pauses a turn. On `stop_reason: "pause_turn"`, which marks a server-side tool loop at its iteration limit, the runner hands back the paused turn as the final message and raises no error. On these releases, handle `pause_turn` in a manual loop that appends the paused response and resends the request.